**Small team, internal Agent Skill, trusted author. I thought formal review was only for third-party Skills?**

Internal contributions go through it as well. During the create-and-review stage of the enterprise Skill lifecycle, the author follows Skill authoring best practices, and two things are required before approval. One is a security review using the review checklist, which includes reading all content in the Skill directory, running scripts in a sandboxed environment, and checking for hardcoded credentials and network calls. The other is an evaluation suite of representative queries. Separation of duties also applies: a Skill's author should not be its reviewer, so assign the review to someone else on the team.